SEP-932, created on 2025-07-08, established the formal governance model for the Model Context Protocol (MCP) project. It defined the project's organizational structure, its decision-making processes and its contribution guidelines, which it described as necessary for transparent and effective stewardship. The proposal also introduced the Specification Enhancement Proposal (SEP) process, the mechanism for managing changes to the protocol. SEP-932 has Final status and is kept as a historical record, so it does not show later changes.